**My project export stops early or ignores my cursor**

*I reused my chat pagination code (`first_id`/`last_id`) for Claude Enterprise Compliance API project lists, and I stop when a page is short. What's wrong?*

Both habits fail here. Chats and the Activity Feed use those cursors, but List projects and List project attachments return an opaque `next_page` token. Send it as the `page` query parameter on the following request. This example assumes `NEXT_PAGE` holds the token:

```bash
curl --fail-with-body -sS -G \
  "https://api.anthropic.com/v1/compliance/apps/projects/claude_proj_01KGp4eZNug9ri4kE35RSppq/attachments" \
  --data-urlencode "page=$NEXT_PAGE" \
  -H "x-api-key: $ANTHROPIC_COMPLIANCE_ACCESS_KEY" \
  -H "anthropic-version: 2026-10-21"
```

A short page doesn't signal the end either. A response can contain fewer entries than `limit`, even zero, while `has_more` is still `true`. Stop only once `has_more` is `false`.